**Acceptance test: five checks before handing over a server**

Run these checks on a self-hosted Claude Managed Agents server after you configure it. Each one has an expected result and the setting that explains it.

1. **Use a repository URL on a host that you didn't list.** Expect a `400`. The message will say that the URL must be on `github.com`, and it says so even when `git.allowed_hostnames` holds other hosts. Read it as "this host isn't on the list".

2. **Have an agent push to an allowed branch, then to another branch.** The first push should pass. The second should fail unless an entry in `git.allowed_push_refs` covers it, either by naming that branch under `refs/heads/` or by ending in `/` above it. If both fail, confirm that the setting exists, because no push is possible without it.

3. **Have an agent push a tag, then delete a branch.** The server always refuses both.

4. **Ask an agent to call `web_search` or `web_fetch`.** With no `web_tools` keys in the settings file, `web_tools.enabled` (`CMA_WEB_TOOLS__ENABLED`) is `false` and the tools are off. If they work although you never wrote `enabled`, look for another `web_tools` key, since setting one changes the default to `true`.

5. **Store a vault credential of type `wag`.** This type is for workload authorization grants, in which the server asks an OAuth authorization server for an agent's access token. The server accepts no new `wag` credential without the file-only list `agent_identity.wag.authorization_servers`, and calls under a stored one fail. Grants also need the agent identity settings and entries in `mcp.allowed_hostnames`. There is no OAuth client secret to verify, because the agent identity signing key authenticates the client. An entry carries `client_id` if the authorization server needs a registered client.